**Checking whether a Windows machine can run a session in WSL**

Suppose a Windows 11 laptop has WSL 2 and Ubuntu set up, but nobody has installed `git` in Ubuntu. That machine is still one step short, since `git` has to be present inside the distribution. A Windows 10 machine with only WSL 1 falls short for a different reason: version 1 is unsupported. Windows 10 or 11, WSL 2, one or more installed distributions and in-distribution `git` together make up what Claude Code Desktop needs for a WSL session.